# Troubleshooting: `cache_control` Is Set but Claude API Requests Miss the Cache

**Symptom.** Requests include `cache_control` breakpoints, the markers that end a cacheable prompt prefix, yet prompts that look alike do not reuse the cache.

**Likely cause.** Something early in the prompt differs between requests. Claude API prompt caching matches on the prefix, so one change removes the cache for everything positioned after it. Prompts that look the same to a reader can still differ in their bytes.

**What to look for.** Compare two consecutive requests and check for these differences:

- a timestamp, particularly one in the system prompt header, which makes all later content uncacheable whatever markers follow
- JSON keys emitted in a different order
- a different tool in the tools list
- a UUID or random ID generated per request

**Fix.** Values that change on every request should be deleted from the prompt or relocated to its very end. Then confirm that stable content physically precedes volatile content once the prompt is rendered.

**If the cause is still hidden.** Run the full optimization workflow on the prompt-building code. Start by tracing where `system`, `tools` and `messages` are constructed and which inputs reach them. Sort those inputs by how stable they are, and verify that the rendered order agrees with that ranking. Next, set the breakpoints at the boundaries between stability levels. Finish with an audit for silent invalidators, meaning inputs that alter the prefix unnoticed.